**`@anthropic-ai/bedrock-sdk` in TypeScript: a US regional call**

The `@anthropic-ai/bedrock-sdk` package exports `AnthropicBedrock` as its default, the TypeScript client for Claude on Amazon Bedrock (`bedrock-runtime`). The constructor option `awsRegion` sets the region, and the `us.` model prefix selects the US regional endpoint (CRIS). For Claude Opus 4.6 and other models numbered 4.6 or lower, install it with `npm install @anthropic-ai/bedrock-sdk@0`.

```typescript
import AnthropicBedrock from "@anthropic-ai/bedrock-sdk";

const client = new AnthropicBedrock({
  awsRegion: "us-west-2"
});

const message = await client.messages.create({
  model: "us.anthropic.claude-opus-4-6-v1",
  max_tokens: 256,
  messages: [{ role: "user", content: "Hello, world" }]
});
```